**We're a polyglot shop leaving the Vertex clients behind. What's the new client name in each non-Python SDK for the Anthropic managed offering?**

When you migrate from Claude Models on Google Cloud (Google managed) to Claude Models on Google Cloud (Anthropic managed), make these replacements in the code that imports and creates your client:

| Language | Google managed | Anthropic managed |
|---|---|---|
| C# | `AnthropicVertexClient` | `AnthropicGoogleCloudClient` |
| Go | `vertex.WithGoogleAuth()` | `googlecloud.NewClient()` |
| Java | `VertexBackend` | `GoogleCloudBackend` |
| PHP | `Anthropic\Vertex\Client` | `Anthropic\GoogleCloud\Client` |
| Ruby | `Anthropic::VertexClient` | `Anthropic::GoogleCloudClient` |
| Rust | `vertex::ClientBuilder` | `google_cloud::Client` |

Install the SDK package that provides the new client before changing the code.